**Q: The language server in my Claude Code plugin is slow to exit cleanly. Does it get killed, and can I give it longer?**

It is terminated once a timeout runs out, and you can change that timeout. The optional `shutdownTimeout` field in the server's `lspServers` config sets how many milliseconds Claude Code waits for a graceful shutdown. The value must be a positive integer. When the time elapses, Claude Code terminates the server process. On Claude Code v2.1.333 or later, the default is `60000`, which is 60 seconds.

This config in `plugin.json` allows two minutes:

```json
{
  "lspServers": {
    "go": {
      "command": "gopls",
      "args": ["serve"],
      "extensionToLanguage": { ".go": "go" },
      "shutdownTimeout": 120000
    }
  }
}
```